**A product catalog and dozens of tool schemas on every call**

A sales agent running on Claude carries a full catalog and a long tool list in each request, though a typical question touches one entry and one tool. Both can be fetched when needed instead. For the schemas, check their size: below roughly 10K tokens the search step only adds cost, and larger sets point to tool search with `defer_loading`. For the catalog, a tool or skill is the lever, unless most of it is needed per call or eval cases that depend on rules Claude must seek out start failing.